An admin defines a tag's values, and a member's Claude app sends a value outside that set. The admin can find the person to ask by filtering on the text that the affected row shows and swapping the tag grouping for `actor`. Such rows are easy to spot in the beta Usage and Cost Analytics API on Claude Platform (header `analytics-usage-cost-2026-08-24`), because their chat and session tag value in `tags.claude_apps` starts with `anthropic:unknown`.